The content calendar in `okonkwo-campaign.md`, the worked example of the social-content-engine skill in Anthropic's small-business plugin, is a table with six columns: Date, Channel, Path, Theme, Asset type and Angle. Path records how each row is produced: Canva (social) for a generated design, a repurpose of an earlier design, or Text-only. Theme takes one of four values in the example, namely Useful, Offer, Proof and People. One row reads Jul 15, Instagram feed, Canva (social), Proof, Square post, "Kirby Street install, before and after."